# How to warm the Claude prompt cache before a question arrives (Python)

These steps follow the speculative prompt caching example in the Claude Cookbook (May 15, 2025). The pattern loads a large context into the prompt cache while a user types, so that the first token of the answer arrives sooner.

**1. Install and configure.** Run `%pip install anthropic httpx` in the notebook. The example works asynchronously, with `AsyncAnthropic` and `asyncio`.

```python
import asyncio
import copy
from anthropic import AsyncAnthropic

MODEL = "claude-sonnet-5-5"
DEFAULT_CLIENT_ARGS = {
    "system": "You are an expert systems programmer helping analyze database internals.",
    "max_tokens": 4096,
}
```

**2. Mark the context for caching.** Put it in a text block of a user message and attach `cache_control` to that block. Here `context_text` holds the large context.

```python
initial_message = {
    "role": "user",
    "content": [
        {
            "type": "text",
            "text": context_text,
            "cache_control": {"type": "ephemeral"},
        }
    ],
}
```

**3. Send a one-token request.** The helper copies the default arguments, lowers `max_tokens` to 1 and sends the context message alone.

```python
async def sample_one_token(client: AsyncAnthropic, messages: list):
    args = copy.deepcopy(DEFAULT_CLIENT_ARGS)
    args["max_tokens"] = 1
    await client.messages.create(messages=messages, model=MODEL, **args)

client = AsyncAnthropic()
cache_task = asyncio.create_task(sample_one_token(client, [initial_message]))
```

Start the task when typing begins, and run `await cache_task` once the question is in, to be sure that warming has finished.

**4. Add the question.** Make a deep copy of the original message and append the question as its own text block, so that it follows the block carrying `cache_control`.

```python
full_message = copy.deepcopy(initial_message)
full_message["content"].append(
    {"type": "text", "text": f"Answer the user's question: {user_question}"}
)
```

Send `full_message` with the same `MODEL` and the unmodified `DEFAULT_CLIENT_ARGS`, which allow up to 4096 output tokens for the real answer.